The core architecture in the Zoom plugin's Contact Center Integration guide is a five-step sequence for Zoom Contact Center integrations:

1. Initialize context and identity.
2. Start the channel service.
3. Handle engagement events and context switches.
4. Persist engagement-scoped workflow state.
5. End and clean up channel services.

This guide belongs to the partner-built Zoom plugin for Claude in the anthropics/knowledge-work-plugins repository.